An analyst who follows heavily indebted industrial companies, Yuki has tracked quarterly report dates for years but once overlooked the day a large loan came due. She wonders whether an event tracker would catch dates like that.

The catalyst-calendar skill in the equity-research plugin of Anthropic's anthropics/financial-services repository includes them. It sorts catalysts, meaning upcoming events that could move a stock, into four categories: earnings and financial events, corporate events, industry events and macro events. The earnings and financial category has five items: the quarterly earnings date and time (pre- or post-market), the annual shareholder meeting, investor day or analyst day, capital markets day, and debt maturity or refinancing dates. The loan date that Yuki missed falls under that last item, so it is gathered for each company alongside the earnings report.